The `update` method on `$client->beta->agents` changes a Claude Managed Agents agent from PHP. It receives the agent's ID as its first, positional argument, then the named `version` argument, then whichever fields are being changed. An update that alters the agent produces a new version, and the returned object reports that number in its `version` property.

```php
$updatedAgent = $client->beta->agents->update(
    $agent->id,
    version: $agent->version,
    system: 'You are a helpful coding agent. Always write tests.',
);
echo "New version: {$updatedAgent->version}\n";
```